Suppose a session's agent hands work to a subagent on a self-hosted Claude Managed Agents server, and you want all the usage counted against the session's agent. A header can carry that agent's ID on every model call, the subagent's calls included. In `inference.headers`, the map of headers sent with model calls, set the header's value to:

```yaml
{ from: agent_id }
```

The same form, `{ from: <source> }`, accepts other sources for metering: `environment_id` for the session's environment, `session_id` for the session itself, and `request_id` for the individual model call.